**Who tells me which agents to create in Keycloak, and do I wait until the operator is done?**

*I administer Keycloak only and can't see into the deployment.*

The operator of the self-hosted Claude Managed Agents deployment gives you each ID and its scopes. Timing depends on whether the agent exists yet. For agents and subagents that already exist, add a user apiece during your setup. For new ones, repeat the same steps each time, once the operator has set up their server.

Warn the agent builders about the interval in between: until the operator's server setup is done, the deployment can refuse to save an agent that names the MCP server.